`wix-stores-cro-experiments` is one of the skills in WiX Stores Sales & CRO - Automations.app, a plugin listed in the Claude marketplace; CRO means conversion rate optimization. The skill creates a measurable conversion experiment around something observed in a Wix Stores shop: a product page, gallery, offer or signup. Its stated uses are Wix Stores change plans, analytics guardrails and mobile merchandising.